# Design note: running many push subscriptions with MCP Events

**Context.** An agent host needs to watch several upstream event types at the same time through the MCP Events extension, SEP-3415 (created 2026-10-05, Final). The SEP preserves the design as accepted, and the current MCP specification is authoritative.

**One stream per subscription.** Push delivery uses a long-lived `events/stream` request, and a client MAY hold several open concurrently. Adding a subscription means opening another stream. Removing one means cancelling that stream alone, leaving the others running.

**Transport cost.** Each stream occupies a TCP connection on HTTP/1.1. A host with many subscriptions therefore depends, in effect, on HTTP/2 multiplexing.

**Routing.** The host keeps a map from request `id` to subscription. Every `notifications/events/*` message echoes that `id` in `params._meta["io.modelcontextprotocol/subscriptionId"]`, the core protocol's correlation key for subscription streams. This heartbeat belongs to the stream opened with `"id": 1`:

```json
{"jsonrpc":"2.0","method":"notifications/events/heartbeat","params":{"cursor":"historyId_99850","_meta":{"io.modelcontextprotocol/subscriptionId":1}}}
```

On stdio, concurrent streams share stdout, and this key is what separates them.

**Removal.** The mechanism depends on the transport.

- On Streamable HTTP the client aborts the request stream, and no result is sent.
- On stdio the client sends `notifications/cancelled` with the `requestId` of the `events/stream` request.

Either way, the server MUST stop delivering and free the associated resources. A stdio server MAY follow up with `StreamEventsResult`, the empty final response. Omitting it is the expected behavior, because the core protocol says that servers SHOULD NOT respond to cancelled requests.

**Server capacity.** These requests stay open until they are cancelled. For that reason, server SDKs MUST exempt `events/stream` from any general cap on concurrent requests.